"Before" and "on" are the two answers to when you must act for an ECDSA key replacement on the beta Access Transparency log. If the verification code is your own, act before the switch date (the first day of signing with the new key) by loading the new key's fingerprint along with that date. The answer "on" applies to teams running Anthropic's tool: the switch date itself is the day to upgrade `axt-verify`.